**Cloud or self-hosted environment? Choosing for Managed Agents on Claude Platform on AWS**

Managed Agents sessions, reached through `client.beta.sessions.*`, run on either a cloud environment or a self-hosted one. On Claude Platform on AWS, start from what you know of the first-party Claude API, because Amazon Bedrock's feature-availability limits have no bearing on this Anthropic-operated service. Only three Managed Agents behaviors differ, and two of them turn on the environment type.

**Does the agent need a memory store?** If so, pick a cloud environment, where memory stores attach as usual. A session on a self-hosted environment cannot have one, and the platform refuses the combination when the session is created.

**Will you run your own workers?** A self-hosted worker authenticates with IAM/SigV4 or an AWS-Console API key plus the `AnthropicSelfHostedEnvironmentAccess` managed policy. If your workers currently hold Console-generated environment keys, plan to replace them, because the AWS endpoint does not accept those keys.

**Will the session go a long time with no user input?** This third difference is a limit on the session: 6 hours is the longest that it can run autonomously, meaning with no user events, before reauthentication is needed. Sending any user-role event lets it carry on.

As an example, consider a research agent that must keep notes in a memory store and may work for nine hours unattended. It belongs on a cloud environment, and its application has to send a user-role event to take the session past the 6-hour limit.